**Mouse capture in Claude Code fullscreen rendering**

Mouse capture is part of fullscreen rendering, the research preview renderer of the Claude Code CLI. Claude Code takes mouse events and handles them inside the app: in-app selection replaces the terminal's native click-and-drag selection, and the mouse wheel moves through the conversation. Mouse capture can be turned off separately if it gets in the way of your workflow, and the flicker-free rendering stays in place when you do.